**Q: Seems like whether agents compile during translation should depend on how fast the compiler is. Does that match what Anthropic's engineers did?**

It does. Anthropic's July 16, 2026 migration article calls compiler placement an important design decision in step 3, the translation step. Mike Krieger ran the TypeScript compiler inside every loop of his Python-to-TypeScript port because it checks a unit in seconds. Jarred Sumner banned the compiler from the loop entirely in Bun's Zig-to-Rust port and deferred it to step 4, because cargo takes minutes.

Steps 4, 5 and 6 (compile, run, and match behavior) share the same loop architecture and need progressively less human judgment. Step 4 may often dissolve into step 3, depending on the language and size of the migration.